Looking at a trace of his lesson-planning agent, a developer at an online school suspects a clock bug: a child step lasts far longer than the request above it.

Nothing is broken. The child is the Claude API's `anthropic.session.turn` span (`gen_ai.operation.name=invoke_agent`), which covers one Claude Managed Agents turn on one thread (one agent's conversation), from running to idle. Its parent is the request that started it: `sessions.create` when the session was given `initial_events`, and `sessions.events.send` for later messages and tool results. `sessions.create` returns as soon as the turn starts, so the turn outlasts it.

To learn why a turn ended, he reads `anthropic.session.turn.stop_reason`, which matches the stop reason on the session's idle event: `end_turn`, `requires_action` or `retries_exhausted`. These OpenTelemetry spans are in beta, exist on the Claude API only, and reach his backend through a telemetry destination registered in the Console.